**A call to the Anthropic API about every 30 seconds**

A request to the Anthropic API that repeats roughly every 30 seconds and reports details like a version and a random ID is a heartbeat. The same sender uses its key to obtain short-lived tokens, exchanges runner and session credentials for Anthropic tokens, and retrieves the GitHub relay's certificate authority (CA) certificate. No telemetry accompanies these calls, and no other Anthropic address is contacted on its own behalf. The sender is the running self-hosted Agent Proxy for Claude Code.